**Q: I sent garbage to my MCP server through the MCP Inspector and it errored, as expected. That counts as a pass, doesn't it? An error is an error.**

Only if it is the error you meant to return. When you test a Model Context Protocol server with the MCP Inspector, verify that its errors are as intentional as its successes.

Apply that check to each edge case in the recommended workflow: invalid inputs, missing required prompt arguments, concurrent calls and, for HTTP servers, both protocol eras (`legacy` and `modern`). For each one, read what came back and compare it with what you designed the server to say. The Inspector's web client helps here, because it shows rendered results with the Protocol tab beside them.